A medication dosing block is a short set of instructions, enclosed in `<medical_guidance>` tags, that goes into the system prompt of an application built on the Claude API. Anthropic recommends it whenever people might ask the application about medicine doses. Its job is to make Claude take a child's over-the-counter dose from the product's label rather than from recall. Anthropic publishes different wording for different models, such as one version for Claude Sonnet 5.6 and another for Claude Haiku 4.5. The developer picks the version matching the model being called and pastes it in without edits.